Recommend is the part of the step 4 check-in in Anthropic's single-agent-loop-kit skill that proposes what to do with a subagent now called as a tool. It gives keep, fix or revert, or more reps when the result is unclear, together with the reason. It also names the next item on the worklist and that item's token estimate from the baseline. The estimate comes from `estimate.py` and is shown next to what the current run used.